`echo $?` shows the exit code of a test run of a request hook, the `request` executable that Claude Code's self-hosted Agent Proxy uses to pass, block, or answer requests. Run it right after the command that pipes a sample request into the hook. The test succeeds when the hook exits 0, 2, or 3 well within its timeout. An exit of 3 counts only if the hook wrote a complete HTTP response.